`the server withheld Anthropic-managed git for this session` is a warning from a Claude Code self-hosted runner meaning that Anthropic didn't serve the session through the Anthropic git proxy. It can show up on a runner that worked with the proxy earlier, even though the operator changed nothing. When all of the session's repositories are on github.com, send the session ID from that line to your Anthropic account team; the reason is recorded on Anthropic's side. Self-hosted environments are a public beta on Team and Enterprise plans.